A university's audit tool needs one week of one researcher's desktop sessions with Claude, and the developer cannot find a user parameter. The Compliance API local session list for Claude Enterprise, `GET /v1/compliance/apps/sessions/local`, has no user or organization filters, unlike the remote list. It returns metadata only, without transcript content, for every linked organization your key can read.

Narrowing happens by time, with `created_at.gte`, `created_at.gt`, `created_at.lt`, and `created_at.lte`. Each takes an RFC 3339 timestamp with a required UTC offset:

```bash
curl -sS -G "https://api.anthropic.com/v1/compliance/apps/sessions/local" \
  -H "x-api-key: $ANTHROPIC_COMPLIANCE_ACCESS_KEY" \
  -H "anthropic-version: 2026-10-21" \
  --data-urlencode "created_at.gte=2026-07-01T00:00:00Z" \
  --data-urlencode "created_at.lt=2026-07-08T00:00:00Z"
```

The upper bound must be later than the lower one, otherwise the call returns 400 Bad Request. Equal bounds are allowed only when `created_at.gte` is paired with `created_at.lte`. The tool can then pick out the researcher by each returned session's `user.id`.